# Worked example: preparing a connector that requires sign-in

A small team runs a project-tracking service and has built an MCP (Model Context Protocol) server for it with three tools: `list_tasks`, `create_task` and `delete_task`. Users must sign in to the service before the tools work. The team wants the server listed in the Claude connector directory.

**New users.** Some people who find the connector will have no account with the service. The team adds Claude as a sign-in option, which lets those people sign up for the product with their Claude account in the course of connecting.

**Testing.** A developer calls all three tools in the MCP Inspector (https://modelcontextprotocol.io/docs/tools/inspector), then sets the server up as a custom connector in Claude and tries the three tools there. Suppose `delete_task` answers a bad task ID with only "Bad Request". The developer replaces that with an actionable error message, since generic errors without detail fail review.

**The portal.** At **Test & launch**, the developer portal wants confirmation that every tool went through both the Inspector and the custom connector. The team has covered all three tools both ways and confirms.

**A possible second review.** Suppose Anthropic later escalates the Community listing to Verified review. The team should expect a slower, higher-touch process than the automatic approval it first received, with reviewers functionally testing `list_tasks`, `create_task` and `delete_task` individually. Because this connector needs sign-in, an Anthropic reviewer sends the author an email requesting test access.